Before letting her refactoring agent loose, Lena copies the whole project folder so that she can restore it if the edits go badly. She builds with the Python Claude Agent SDK and often wants to try one approach, undo it, and try another.

File checkpointing replaces the manual copies. It reverts file changes made during a session back to a specific checkpoint. Version 0.1.15 of the Python SDK added it in two parts: the `enable_file_checkpointing` option in `ClaudeAgentOptions`, and the `rewind_files(user_message_id)` method on `ClaudeSDKClient` and `Query`.

Lena turns on `enable_file_checkpointing` in her options and runs the session. When a refactor disappoints her, she calls `rewind_files()` with the ID of the user message she wants to return to. The feature is useful both for exploring different approaches and for recovering from unwanted modifications.